Which beta feature should a new integration pick to have Claude summarize older turns on the server? The Claude API has two candidates, and each is enabled through its own beta header. One compacts when the application sends a request, and the other, compaction at a token threshold, compacts when input tokens reach a trigger. The first covers more common use cases, and Anthropic advises using it wherever it is available. Its name is compaction on demand.